**Decision Guide: Matching a Buyer's Question to a Tropic Tool Name**

Tropic's listing in the Claude marketplace starts from one premise: software and AI pricing isn't public, so "searching the internet won't tell you if you're overpaying." The listing's next sentence is "Tropic will." A buyer who connects Tropic to Claude gets a set of tools (named functions available to Claude), and the names indicate the subject of each one. This guide pairs subjects with tools on the basis of those names, covering nine tools in two groups.

**If the question is about a supplier, a negotiation or insights**

- For a supplier, the matching names are `get_supplier_intelligence` and `list_supplier_products`.
- For a negotiation, the matching name is `get_negotiation_playbook`.
- For insights, there are two names, `list_expert_insights` and `list_market_insights`.

**If the question is about contracts or redundant spending**

- For contracts, the names to look at are `list_contracts` and `query_contract_documents`.
- For redundant spending, Tropic has a pair of tools, `list_redundant_spend` and `get_redundant_spend`.

As an example, consider a buyer preparing to discuss a software contract with a supplier. The names that mention contracts are `list_contracts` and `query_contract_documents`, the names that mention suppliers are `get_supplier_intelligence` and `list_supplier_products`, and the one that mentions negotiation is `get_negotiation_playbook`. A buyer whose concern is redundant spend would instead look to `list_redundant_spend` and `get_redundant_spend`.